The same transcripts give two different outcomes at a veterinary-clinic scheduling service on `claude-opus-5-5`. After its instructions were reworded, measuring a saved conversation's size returns a 400 error, yet submitting that conversation in the bulk job does not. The developer suspects that one of the two is broken.

Both behave as documented. The reworded `system` prompt makes later thinking blocks fail the prefix check, which tests whether content before a block changed after Claude produced it. Token counting on the Claude API can answer with "The block is bound to a different conversation." A Message Batches item that leaves `prefix_mismatch_behavior` unset never gets that error: the API drops the invalid blocks or, on some models, can let them through.

To count without the error, set `thinking.block_binding.prefix_mismatch_behavior` to `"drop_block"` and send `anthropic-beta: thinking-binding-controls-2026-08-01`.